Two worries hold up a weather-app team that is ready to bring back its forecast-validation agent: one container looked tampered with, and several sessions have sat untouched for nine days.

Both need action before unpausing on a self-hosted Claude Managed Agents server. Stop every sandbox you suspect, because one that still runs can regain Git and gateway access. Then reset idle time, because a session past its idle limit can lose `/workspace` soon after the unpause. On Docker Compose, `CMA_SANDBOX_WORKSPACE_KEEP` in `.env` sets that limit, 7 days by default.

An administrator resets it by sending an update with no changes to each idle or `paused` session, once the agent is `paused` and just before unpausing. In the Python SDK:

```python
client = Anthropic()

for session in client.beta.sessions.list(
    agent_id="agent_local_011CYm1BLqPXpQRk5khsSXrs", statuses=["idle"]
):
    print(session.id, client.beta.sessions.update(session.id).updated_at)
```